# Troubleshooting: a tab is missing in the MCP Inspector web client

**Symptom.** You connected the MCP (Model Context Protocol) Inspector web client to a server, and a tab you expected is not in the tab bar.

**Cause.** Only **Servers** (the server list and per-server settings) and **Protocol** (the JSON-RPC transcript) are shown unconditionally. Every other tab depends on the server's capabilities, its extensions, its transport, or the connection's protocol era, which is either legacy or modern.

**Check the capability.**

- **Tools** needs `tools`. It browses schemas, takes arguments, calls tools and shows results.
- **Prompts** needs `prompts`. It lists prompts, accepts arguments and previews the generated messages.
- **Resources** needs `resources`, for browsing, reading and subscribing.
- **Logs** needs `logging`. It shows `notifications/message` output and the level control suited to the era.
- **Apps** needs the server to expose MCP App tools, whose UI it renders in a sandboxed frame.

**Check the era and extensions.**

- **Tasks**, which tracks long-running tool calls, needs `capabilities.tasks` in the legacy era or the tasks extension in the modern era.
- **Skills** needs the Skills extension (SEP-2640) and works in both eras.
- **Events** needs the Events extension and a modern-era connection.

**Check the transport.** **Network** (HTTP status, headers, bodies) belongs to HTTP / SSE servers, and **Console** (the process's `stderr`) belongs to stdio servers. The two are never present together, so the absence of one of them is normal.

**Check the sidebar.** If the monitor group is pinned, Tasks, Logs, Protocol, Network and Console sit in the right-hand column and not in the tab bar.